Dele, a data analyst, notices a gap in the numbers he reports on Claude Code usage and wonders whether someone changed a data-related setting around that date. Guessing from the chart alone gets him nowhere.

With access to the Compliance API, he can check whether two relevant settings were changed. `GET /v1/compliance/activities` returns `ClaudeOrganizationSettingsUpdated` activities, each with an `updates` array naming the settings that changed. The Claude Code GitHub analytics setting appears under `type` `"claude_code_github_analytics_enabled"`. The Claude Code metrics logging setting appears under `"claude_code_metrics_logging_enabled"`. Each of these updates has an optional `previous_value` and `current_value` that is a boolean or null, for instance:

```json
{
  "type": "claude_code_metrics_logging_enabled",
  "previous_value": true,
  "current_value": false
}
```

The two settings are recorded under separate identifiers, so Dele searches for both.